**Q: I timed our Claude endpoint last Tuesday and again today after a tweak. It's faster, so we're done, right?**

That comparison doesn't hold, because latency varies with traffic load and time of day. The claude-api skill's `latency-optimize` workflow times the current setup beside the change in one run, on the same tasks and from the same client.

Timing a change in that workflow involves four topics, all covered by its measuring reference under `shared/latency-optimization/`: what to log, percentiles, comparing two versions and the probe script, `latency_probe.py`, which times one request shape without running the app. Percentiles describe the spread of waits, as in "the slowest 1 in 10 replies take 14 s". A difference inside the noise is reported as "can't tell".